An administrator hands the developer of a campground reservation bot a service account key file. Filling in the container's settings, the developer sees `ANTHROPIC_GOOGLE_CLOUD_PROJECT` and `ANTHROPIC_GOOGLE_CLOUD_WORKSPACE_ID` and goes looking for a sibling variable that would hold the key's location.

None exists. The SDK client for Claude Models on Google Cloud (Anthropic managed), the Claude API reached through a Google Cloud project, has environment variables for the project, workspace ID, location and base URL, but none of its own for the credential. The variable to use belongs to Application Default Credentials (ADC), Google's way of locating credentials. Set it to the key file's path:

```bash
export GOOGLE_APPLICATION_CREDENTIALS=/secrets/campground-sa.json
```

ADC comes last in the client's credential order. If the code passes a token provider or a Google credentials object when it creates the client, that option is used first.